**How wide is the reach of an organization's compliance settings over Claude Compliance API deletes? I want to know where to add the extra 403 handling.**

Two calls can be refused this way, and both involve the new projects experience:

```text
DELETE /v1/compliance/apps/projects/{project_id}
DELETE /v1/compliance/apps/chats/files/{claude_file_id}
```

The first applies when the target is a project in the new projects experience. The second applies when the target is a file belonging to such a project. On these paths a 403 `permission_error` may come from organization settings even though the key carries the right scope. Check `error.details.error_code` there for `organization_requires_own_api_key` or `organization_compliance_restricted`, and allow for a 403 that carries no code at all.